**I want my MCP App to be easy to find, usable inside an agent flow, and buildable in something other than TypeScript. Is all that handled by one group?**

No, those three needs cross group lines. The MCP Apps Working Group maintains the official Model Context Protocol extension for interactive user interfaces, and it coordinates with a different partner on each:

- **Being found:** app discovery, distribution, and metadata are worked out with the Registry WG.
- **Agent use:** interactive UI within agentic flows and task lifecycles involves the Agents IG.
- **Other languages:** per-language SDK support, SDK consistency, and support outside the TypeScript reference implementation involve the SDK WG.

This cross-cutting coordination is itself part of the MCP Apps Working Group's scope.